A general error, or no text at all, is what some screens and older Claude app versions can show after an AI security server denies an upload in an Inference hooks file check (Claude Enterprise beta). Usually, though, the member gets an explanation, the file stays unsent, and removing it may be necessary before sending what was typed. That explanation normally ends with the organization's custom blocked prompt message and opens with text that the server supplies in `deny_reason`.